Validation of `configs`, the per-member settings object on the client toolsets `computer_toolset_20260801` and `browser_toolset_20260801`, fails in three cases on the Claude API. The first is a key that isn't a known member name. The second is a member value holding any field besides `enabled` or `defer_loading`. The third is a `configs` that disables every member; when no member should be offered, drop the toolset entry from `tools`. This entry illustrates the second case and is rejected:

```json
{
  "type": "browser_toolset_20260801",
  "configs": {
    "javascript_exec": { "cache_control": { "type": "ephemeral" } }
  }
}
```